A developer at a school district is reading Anthropic's `anthropics/k12-teacher-skills` repository and wants to understand how a Markdown outline turns into the structured plan a teacher receives.

The social studies reference for the `k12-lesson-differentiation` skill spells out the mapping for the teacher plan document (`id: teacher_plan`). Its outline defines the content and order of the document's `sections`. Each `##` heading becomes one section, and the body beneath that heading becomes the section's blocks. This heading and body from the outline, for example, yield one section:

```markdown
## Learning Objective
[Same objective across all tiers — preserved from source lesson]
```

Two block types have assigned uses. Claude is to use `from_shared` blocks for the standard, the misconceptions and the exit ticket, and `labeled` blocks for the bold fields. The developer can read the outline's `##` headings from top to bottom to learn the order of the finished plan.